**Claude Desktop on 3P goes through our proxy, but session traffic skips it. How is that possible?**

The app window and the agent resolve the proxy differently. The agent is the Claude Code engine that Claude Desktop on 3P runs for sessions in the Claude and Code tabs, and it never reads the operating system's proxy settings itself. At session start, the app asks the OS, including any PAC (proxy auto-configuration) script, which proxy applies to your inference endpoint. When that answer is `DIRECT`, or names only a SOCKS proxy, the agent can end up connecting directly even though the app's own requests are proxied. A SOCKS answer shows up in `main.log` as a `Skipping SOCKS proxy entry` line.